**`tool_result` and `tool_use_id` in the Claude Messages API**

A `tool_result` block carries the output of a client tool back to the Claude API, and it is sent inside a `user` message. Its `tool_use_id` field is set to the `id` of the `tool_use` block that it answers, which is the block in which the call was made. Its `content` field holds the output, here a temperature.

```json
{
  "role": "user",
  "content": [
    {
      "type": "tool_result",
      "tool_use_id": "toolu_01A09q90qw90lq917835lq9",
      "content": "15 degrees"
    }
  ]
}
```